An office automation consultant has Claude editing spreadsheets on a virtual desktop. The work has to be saved and windows have to be switched with keyboard shortcuts, and she needs to know how a shortcut made of several keys is written.

The `key` action of the Claude Messages API's `computer` toolset handles it. The call appears as a `ComputerKeyToolUseBlock` with a `ComputerKeyInput`, and it presses a key or key combination on the keyboard. A "+" combines modifiers with a key. Examples are "ctrl+s", "alt+Tab" and "ctrl+shift+Escape", the last of which joins two modifiers to one key.

The combination goes in the input's `text` field as a single string:

```json
{ "text": "ctrl+s" }
```

Her executor can split `text` on "+" to separate the modifiers, such as ctrl or alt, from the key they accompany.